A small legal-publishing team has a Go service that uploads documents for Claude, and its lead, Tobias, has a rule against shipping on beta interfaces. He also wants Claude to operate a web browser in a later project. He asks which SDK version clears both hurdles.

The answer is version 1.65.0 of the Anthropic Go SDK (anthropic-sdk-go), released on 2026-08-19. That release brought the Files API and the Skills API to general availability (GA), and it added the computer use and browser use toolsets.

A second release came out the same day. Version 1.66.0 added web search config for Claude Managed Agents and memory for self-hosted sandboxes. If Tobias's team also runs Managed Agents and needs either of those, it should pin 1.66.0 or later instead of 1.65.0.